**Seeing and growing an RBAC group's membership in Go**

One path, /v1/organizations/rbac_groups/{rbac_group_id}/members, serves two jobs for a role-based access control (RBAC) group. A POST adds someone and yields a `*anthropic.BetaRBACGroupMember`; the Anthropic Go SDK exposes it as the beta method `client.Beta.Organization.RBACGroups.Members.Add`, with `anthropic.BetaOrganizationRBACGroupMemberAddParams` as the body. A GET shows who belongs and yields a `*pagination.PageCursor[anthropic.BetaRBACGroupMember]`; that is the beta method `client.Beta.Organization.RBACGroups.Members.List`, with `anthropic.BetaOrganizationRBACGroupMemberListParams` as the query. The group ID follows the context in either call.

```go
// addParams and listParams are values of the two types above
added, err := client.Beta.Organization.RBACGroups.Members.Add(ctx, groupID, addParams)
members, err := client.Beta.Organization.RBACGroups.Members.List(ctx, groupID, listParams)
```